**Adding a second model to a Claude workload**

One way to balance cost against intelligence on Claude Platform is to use two models in a workload. Anthropic measured two arrangements for doing so, named the advisor pattern and the orchestrator pattern. One orchestrator measurement, run on Claude Managed Agents, had Claude Opus 5.5 as the orchestrator with Claude Haiku 5.5 subagents. Developers who want to see the two arrangements explained can watch Anthropic's webinar "Building on the Claude Platform."